**Q: Claude Code parameter rules: can I put `model` and `isolation` in one rule? Can I reach nested fields?**

No to both. A `Tool(param:value)` rule is a deny or ask rule that matches a tool call by an input parameter, and each rule names exactly one parameter. Gating on both `model` and `isolation` takes two rules:

```json
{
  "permissions": {
    "deny": ["Agent(model:opus)", "Agent(isolation:worktree)"]
  }
}
```

The parameter you name has to be a direct field of the tool's input, as `model` is on the Agent tool. A field nested inside an object or array can't be named. On a built-in Claude Code tool there is also a type restriction: you can match a parameter only when its value is a string, number, or Boolean.